`cmek_key_disabled` and `cmek_key_network_blocked` are two `error_code` values of the Plugins API, which serves Claude Enterprise organizations. Both arrive with HTTP status `400`. Either one tells the caller that the organization's customer-managed encryption key, the key that encrypts plugin version files and five version fields, is unavailable.